**Q: How do I hide just the password in `DATABASE_URL` from Claude Code's sandboxed commands while keeping the host and user visible?**

Add a `mask` entry with an `extract` pattern to `sandbox.credentials.envVars`:

```json
{
  "sandbox": {
    "credentials": {
      "envVars": [
        {
          "name": "DATABASE_URL",
          "mode": "mask",
          "extract": "://[^:]+:([^@]+)@",
          "onExtractNoMatch": "deny"
        }
      ]
    }
  }
}
```

The parenthesized group captures the password between the colon and the `@`, and only that captured text gets masked, so the rest of the connection string still parses. The `"onExtractNoMatch": "deny"` line unsets the variable if the pattern matches nothing; without it, the default `"warn"` would pass the value through unmasked. Place the entry in `~/.claude/settings.json` or managed settings, because Claude Code discards `mask` entries from project and local settings files.